`max_tokens` goes up to 128,000 on Claude Sonnet 5.5. For agentic coding, set it to that maximum and stream the response. The field limits output in the Messages API, and thinking counts toward it even when the thinking content isn't returned, so it needs room for both reasoning and reply. The Java and PHP SDKs name the field `maxTokens`, while the C# and Go SDKs name it `MaxTokens`.